**User-explicit activation in Agent Skills**

User-explicit activation lets a person turn on an Agent Skill directly, without waiting for the model to decide that the skill is relevant. An agent or development tool that supports Agent Skills should offer it. The most common form is a slash command or a mention, which the harness (the agent software around the model) intercepts:

```
/skill-name
$skill-name
```

Neither form is mandatory. Whoever builds the agent chooses the exact syntax.